A library consortium's developer is writing handover notes for an agent that merges duplicate catalog records. Her successor will ask where the credential for the team's tool-running machines is kept, and whether it lasts forever.

The credential is the environment key that `cma-server-admin bootstrap` creates on a self-hosted Claude Managed Agents server. These two lines of the command's output concern it:

```text
export ANTHROPIC_ENVIRONMENT_KEY='sk-ant-oat01-...'
# key id: 'etok_...'  expires: '...'
```

The command shows the key only once, so it can't be read from the command again later. Three items go into a secret manager right away: the key, its `etok_...` ID, and its expiry.

The key also has a fixed life, because it stops working after 365 days. The handover notes should record the expiry date and tell the next developer to replace the environment key before that date arrives.